**Chromium won't start inside Claude Code's Bash sandbox on my Ubuntu box. Is there a switch for this?**

There is a Boolean setting called `sandbox.allowNestedUserNamespaces`, available in Claude Code v2.1.305 or later. It lets sandboxed commands on Linux and WSL2 create user namespaces. Chromium's own sandbox needs that ability, and so do Electron's sandbox, a nested bubblewrap, and `unshare`.

The default is `false`, which grants nothing extra and leaves the sandbox's normal behavior in place. A `true` counts from user settings, managed settings, or `--settings` JSON, not from project files.

Weigh the cost before you change it. Setting the key to `true` loosens Bash sandboxing, and code started by a sandboxed command can end up running outside the sandbox.